**Full tool list for the LawY MCP server?**

The LawY MCP server, which the LawY plugin in the Claude marketplace uses to let Claude work with your LawY legal matters and documents, provides 11 tools:

```
add_document
create_folder
list_granted_documents
list_granted_folders
list_granted_matters
move_document
read_document_text
read_original_document
request_document_upload
search_granted_documents
update_existing_document
```

Between them, the tools list matters, folders and documents, search and read documents, add, upload and update documents, move documents, and create folders. Four of the names, the three listing tools and the search tool, include the word "granted".